`.kpi-label`, `.kpi-value` and `.kpi-change` style the three pieces of text on a KPI card, the headline number box in dashboards built by the build-dashboard skill of Anthropic's Data Analyst plugin. The label is small, uppercase and in the secondary text color. The value is large and bold. The change figure is small with medium weight. The excerpt gives the type settings.

```css
.kpi-label {
    font-size: 13px;
    color: var(--text-secondary);
    text-transform: uppercase;
    letter-spacing: 0.5px;
}

.kpi-value {
    font-size: 28px;
    font-weight: 700;
}

.kpi-change {
    font-size: 13px;
    font-weight: 500;
}
```